Self-hosted Claude Managed Agents is a beta feature on three platforms: the Claude API, Claude Platform on AWS, and Claude Models on Google Cloud (Anthropic managed). Its beta header is `managed-agents-2026-04-01`. The Google Cloud offering carries one extra condition, which is that you write the worker yourself and have it call the Environments Work endpoints.